**Comparison: four ways of answering that changed in Claude Code 2.1.331**

Several changes in Claude Code 2.1.331 affect how an approval, a refusal or a retry is expressed. They differ in where they apply and in what condition triggers them.

| Where | When it applies | What 2.1.331 does |
|---|---|---|
| Confirmation questions | Stopping auto-connect in `/ide`; `/clear`, `/compact` or `/rewind` in a subagent's view | Yes is listed first and the selection still starts on No |
| VS Code permission cards | `allowManagedPermissionRulesOnly` is set and the card would offer an allow rule | Only Yes and No are shown |
| VS Code proposed diffs | The user saves the diff | The save accepts only after a click or typing in the proposed (right) side |
| `PermissionDenied` hook | The hook gives `retry: true` | Claude is told to repeat the refused call only if the user asked for it |

Two of these changes alter what familiar keys do. In the confirmation questions, pressing Down and then Enter now answers No. On the reduced permission cards, which are VS Code's approval prompts, key 2 is now the No answer.

The diff change comes with feedback. VS Code shows a notification if a save is refused, and also if a close with Save applies nothing. A diff that comes from a terminal session follows its own rule: it opens without taking keyboard focus, and the user answers it by clicking Accept or by using the terminal.

The hook change involves no keys at all. It alters the instruction that Claude receives after a refusal, tying any second attempt to whether the user requested that particular call.